**Disk or RAM: where do Claude thread contents end up?**

*Curious whether the conversation gets saved to a database once I send `thread`. And if it doesn't, is that ZDR?*

Memory only. A message thread is the beta Messages API feature that holds a conversation on the server for a short time. Its contents (the conversation, system prompt and tools) are never written to durable storage. They stay in memory, encrypted under a server-managed key, and are deleted no more than 1 hour after the thread's last use.

The answer to your second question is no. Despite the memory-only design, the zero data retention (ZDR) status of `/v1/messages` requests with `thread` is "Not eligible". Using threads leaves your use of other ZDR eligible features unaffected.